The Mobbin connector for Claude provides three tools, named in its Claude marketplace listing as `search_flows`, `search_screens` and `search_sections`. Each name begins with the prefix `search_`. The connector links Claude with Mobbin, a platform for finding UI (user interface) and UX (user experience) design references for mobile apps, web apps and websites.